**Q: I'm a 1L and just started studying with Anthropic's claude-for-legal law-student plugin. Some of its output has "UNCERTAIN" in brackets followed by an explanation. Did I do something wrong, or is it telling me something?**

It is telling you about its own confidence. The marker has the form `[UNCERTAIN: specific reason]`, and it means the skill is not confident on that specific call. The plugin's README gives three examples: a minority rule, a debatable issue-spot, and a jurisdiction the skill doesn't know well. When you see it, make your own judgment and check the point against its source. It differs from `[VERIFY: claim — check source]`, which marks a statement offered as likely correct but still needing confirmation.